**A saved document reference stops resolving**

A tutoring app saves the identifier of each worksheet that teachers upload for Claude. One morning a lookup fails, and the developer's handler shows only a generic crash message.

The Files API answers with a 404 "file not found" error in two cases: the `file_id` doesn't exist, or the caller has no access to it. The body looks like this:

```json
{
  "type": "error",
  "error": {
    "type": "not_found_error",
    "message": "File `file_011CNha8iCJcU1wXNR6q4V8w` not found."
  },
  "request_id": "req_011CQFYcrRp7mCHLDsAYT8Qt"
}
```

His handler can match on the inner type `not_found_error` and log the `request_id`. He then checks both causes. The worksheet may have been deleted, and deleted files cannot be recovered. Files are also scoped to the workspace they were uploaded in, so he confirms that his API key has access to that workspace.